**``but no `<name>` tool was provided`` and `is not available after the last message`**

These two phrases can end the Claude API error `was found without a corresponding ... block`. In the first, `<name>` is the tool's name, such as `web_search`. Both mean that the request no longer defines a server tool that is still waiting to run. Send the same `tools` array as before. For an MCP tool, also send the same `mcp_servers`.